**`client.getLoggerClient()` and `client.on()` for debugging**

`client.getLoggerClient({ level: 'debug' })` enables SDK logging in a Zoom Video SDK web app, where `client` is the object created by `ZoomVideo.createClient()`. The Zoom plugin's troubleshooting guide pairs it with a second tip: use `client.on()` to log the payloads of `connection-change`, `user-added`, `user-removed` and `peer-video-state-change`, which shows how events are flowing.

```javascript
const loggerClient = client.getLoggerClient({
  level: 'debug'
});

['connection-change', 'user-added', 'user-removed', 'peer-video-state-change'].forEach(event => {
  client.on(event, (payload) => {
    console.log(`Event: ${event}`, payload);
  });
});
```